Managed Agents webhooks let an application hear about major events, such as a session terminating, without polling for them. The feature is in beta, and it requires one beta header, with no other required header of that kind listed for it:

```
managed-agents-2026-04-01
```

Beta headers are how Claude Platform gives access to experimental features before they become part of the standard API.